Testing several prompts under several configurations can be automated instead of run cell by cell in a notebook. For its insurance ticket classifier, the Claude Cookbook guide "Classification with Claude" compares a Simple prompt, a RAG prompt that includes retrieved example tickets, and a RAG w/ CoT prompt that adds step-by-step reasoning. The tool it chooses for this dedicated evaluation is Promptfoo, an open-source toolkit for evaluating large language models.